A Spanish-practice app keeps the whole chat history and resends it to the Claude API with each new message. After one learner's sentence is declined, even "How do I say good morning?" gets declined too.

The innocent follow-ups are not the cause. A conversation that still holds the declined turn keeps getting refusals (responses with `stop_reason` set to `refusal`) from the same model, and the app sends that turn again with every message.

The developer has three ways to recover:

- Remove the declined turn from the conversation.
- Rephrase that turn.
- Continue on the model that answered the retry, if the request was retried on another model.

Sending new messages to the same model on top of the unchanged history won't clear the problem. If the conversation lives in a message thread, the step is different: start another thread.